Several computer use actions can arrive in one turn from Claude Sonnet 5.6, so code ported from an earlier computer use tool version needs an updated request and an agent loop that handles all of them. Two edits come before that: drop the old tool's beta header, and remove the old tool itself, since Claude Sonnet 5.6 returns a 400 error for earlier versions. In its place goes the computer use toolset, `computer_toolset_20260801`.